Every night a logistics company's Python job asks Claude for a long warehouse report and saves it. Nobody watches the text arrive, so the engineer assumed a plain wait-for-the-answer call was right, though she worries about the request timing out.

Streaming, in which the reply arrives incrementally, is the recommended default in the Claude API Python SDK even when only the finished response matters. Opening the request with `client.messages.stream()` and calling `.get_final_message()` yields the complete message and gives timeout protection. No individual events have to be handled, so the job needs no loop:

```python
with client.messages.stream(
    model="claude-opus-5-6",
    max_tokens=64000,
    messages=[{"role": "user", "content": report_prompt}]
) as stream:
    final_message = stream.get_final_message()
```

The variable `report_prompt` holds the job's own instructions. The SDK assembles the text and usage into `final_message`, which the job then saves.